"Put long-form data at the top" is an ordering rule for long context prompting on the Claude API, which concerns large documents or data-rich inputs of 20k+ tokens. Under the rule, long documents and inputs are placed near the start of the prompt, and the query, instructions and examples come below them. The ordering improves performance across all Claude models.